Wildlife tracking data is about to move into BigQuery, and the ecologist in charge has to choose a kind of value for each column: animal names, counts, sighting times, map locations and some free-form sensor payloads. The BigQuery REST API reference in the bigquery plugin's bigquery-api skill (anthropics/claude-tag-plugins) lists fifteen values for a schema field's `type`:

`STRING`, `INT64`, `FLOAT64`, `NUMERIC`, `BIGNUMERIC`, `BOOL`, `BYTES`, `DATE`, `DATETIME`, `TIME`, `TIMESTAMP`, `GEOGRAPHY`, `JSON`, `RANGE` and `RECORD`.

She might pick `STRING` for names, `INT64` for counts, `TIMESTAMP` for sightings, `GEOGRAPHY` for locations and `JSON` for the payloads. `RECORD` is the struct type and carries nested `fields`. No array type appears in the list, because an array is any of these types with `mode: "REPEATED"`.